**Q: How many web fetch error codes in the Claude Messages API? Writing a switch statement.**

Ten. The type that holds them in the Claude Messages API is `WebFetchToolResultErrorCode`, the error code for a web fetch tool result. Three of its ten possible values are `"invalid_tool_input"`, `"url_too_long"` and `"url_not_allowed"`, so a switch covering only those three leaves seven values unhandled. Keep this type apart from web search's `WebSearchToolResultErrorCode`, which has six values. Both include `"invalid_tool_input"`, but `"url_too_long"` and `"url_not_allowed"` are not among the web search values.